# Claim path or direct path: how each proves a pod's identity to cma-dispatcher

`cma-dispatcher` (anthropics/anthropic-cli) serves sandbox pods over HTTPS on routes that match exact path and exact method. `GET /healthz` needs no credential and answers 200. `GET /work-item`, which hands a pod its CMA session's work, authenticates according to `-claim-mode`.

| | Claim path (`sandbox_claim`) | Direct path (`direct`) |
|---|---|---|
| Object named from the session id | SandboxClaim | Sandbox |
| Credential | bearer token | `X-CMA-Assignment-Nonce` header |
| Check | Kubernetes TokenReview | nonce, peer address and pod state |

The claim path exists only on the `v1beta1` Agent Sandbox API. Its token must verify for audience `cma-dispatcher`, belong to `system:serviceaccount:<namespace>:<sandbox service account>`, and carry `authentication.kubernetes.io/pod-uid`.

Choose the direct path for a cluster that bans projected tokens in a sandbox, such as one running the GKE add-on. Three conditions must all hold there: the nonce matches a live sandbox in a constant-time compare, the TCP peer address is the address of that sandbox's pod, and the pod is observed Running. A deleted pod or a changed address is refused, and any ambiguity fails closed.

Several things do not depend on the choice. The object's name is the session id lowercased, with non-alphanumeric runs replaced by `-`, trimmed so that twelve hex digits of `sha256(session id)` fit within a 63-character label. The resolved pod UID alone selects the work item. A successful call returns `{"session_id","work_id","secret","base_url","environment_id"}`, with `secret` carrying the work queue's secret payload verbatim. A 404 tells the pod that nothing is assigned yet and to retry, and a 410 tells it that its item is closed and no other is coming.